**Claiming a gifted Claude plan without a card**

Someone who does not have a credit card, or who would rather not enter one, can still accept a Claude plan received as a present. A credit card is not a requirement on the recipient's side when redeeming a Claude gift subscription. This matters for previously purchased gifts, which expire 365 days after their purchase date.